The Compliance API's rate limiter, which enforces 600 requests per minute for each parent organization, never sees requests that fail authentication. A missing key, an unrecognized key, or a Claude API key sent where a Compliance Access Key or Admin API key belongs is turned away first, at no quota cost. Scope failures work differently: a valid key without the endpoint's required scope spends one quota unit and then receives a 403. The Security posture endpoint is the exception, since it checks scope ahead of the rate limit and its 403 uses no quota.